Moving a Claude Managed Agents integration that uses memory stores (beta) off the Claude API can change two assumptions. On the Claude API, store requests carry `agent-memory-2026-07-22` and the agent sees its cross-session documents in a sandbox directory. One platform removes both: store requests use only `managed-agents-2026-04-01`, and memory tools operated by the service replace the mounted directory, with setup described in AWS's documentation. That platform is Amazon Bedrock.